**Q: We sorted out ZDR with Anthropic a while ago, so I've always treated it as covering whatever we create under our account. Anything wrong with that?**

Yes, that assumption leaves gaps. Zero data retention (ZDR), the arrangement that keeps prompts and responses from being stored at rest after the API response is returned, is enabled one organization at a time. It does not automatically extend to new organizations created under the same account.

For every organization added since your original setup, ZDR is in effect only if your Anthropic account team enabled it for that organization separately. To verify a given organization's Legacy ZDR status, check your contract terms or ask your account representative, and have the account team enable ZDR where it is missing.